Priya, a freelance translator, opens a brand-new folder for a book project and asks Claude to note a deadline. She wonders where the note will be stored, given that the folder holds no to-do list yet.

The task-management skill of Anthropic's productivity plugin (from anthropics/knowledge-work-plugins) settles the location in one rule: "Always use `TASKS.md` in the current working directory." The current working directory is the folder Claude is working in at that moment. If a `TASKS.md` file already exists there, the skill tells Claude to read from it and write to it. If none exists, Claude is to create one from the skill's template, a `# Tasks` heading with Active, Waiting On, Someday and Done sections.

In Priya's empty project folder the second case applies, so the file gets created there, and later requests made from that folder use that same file.